**A customer was in yesterday's list of restricted or banned user profiles and is gone today. Can I mark them as cleared? And is there a push notification I should be using for this?**

Not yet, because there are two explanations. A Claude Platform user profile that drops out of that filtered list either shows no open enforcement action now or was deleted. `GET /v1/user_profiles/{id}` settles it, since the user profile endpoints return a `404` for a deleted ID.

No push option exists: Anthropic sends no webhook events when a restriction or ban opens or ends. Polling is the method. List your profiles at regular intervals and compare `enforcement_status` and `enforcement_actions` against the values from your previous run. On Claude Platform on AWS, these fields don't always report actions.